RocketReach, a connector in the Claude marketplace, can find companies that match an ideal customer profile. Its listing names seven attributes for the match: industry, headcount, revenue, funding, growth, location and tech stack. The search runs from within a Claude conversation and draws on the 60M companies that the listing says RocketReach searches.